`steering-examples.json` is the file in which the Model Builder managed-agent template supplies its example steering events. Model Builder belongs to Anthropic's anthropics/financial-services repository and builds DCF, LBO, 3-statement and comps models. A steering event is an instruction sent to direct a Claude Managed Agent's work, and every managed-agent template in the repository ships with a file of this name.